**Q: We paused directory sync during an identity provider migration, and `sso_provisioning_mode` in the Compliance API no longer shows our SCIM mode. Did someone change the configuration?**

Not necessarily. Rows in the effective organization settings response report the enforced state, not the configuration that was last stored. For `sso_provisioning_mode`, a configured SCIM (System for Cross-domain Identity Management) mode is reported only while directory sync is enabled, so turning sync off explains what you see.

Other rows behave similarly:

- `ip_allowlist_enabled` is `true` only when the allowlist is on and contains at least one active range.
- `code_execution_network_egress_enabled` is `false` any time code execution is off.

To check whether a person edited something, look in the Activity Feed, where changes to most of these settings appear as events.